A graduate student working in Claude kept hitting the same wall: every outside tool she wanted to connect asked her to invent another username and password before she could try it. She wondered whether the account she already used for Claude could stand in.

For supported tools, it can. On December 16, 2026, Anthropic announced Sign in with Claude for plugins, released in beta. Plugins are what connect Claude to apps and tools, and the feature has two sides. Users can sign up for a supported plugin, or sign in to one, with their Claude account. Developers can add Claude as a sign-in option for the plugin they build. The student's shortcut works only where a plugin's developer has added that option, so it covers supported plugins and not every tool.